**Q: I don't have the Learning Commons connector set up. My understanding is that the differentiation skill still runs but flags that in the plan. True?**

Yes. Anthropic's k12-lesson-differentiation skill works with or without the Learning Commons Knowledge Graph (KG), the connector that supplies academic standards. When the KG is not connected, the skill tells Claude to proceed from its best knowledge and to add this footer to the teacher plan: "Generated without the Learning Commons KG. Standard text, prerequisite grounding, and misconceptions reflect general best practice." It also tells Claude not to invent KG citations, so the plan should not present standards or misconceptions as if they came from the Knowledge Graph.